**Claude Enterprise pricing**

Claude Enterprise, an Anthropic plan, costs $20 per seat per month, billed annually. That seat fee is only one part of the cost, since usage is billed separately at standard API rates. The plan also has a 20-seat minimum. Anthropic explains the billing further in an article titled "How am I billed for my Enterprise plan?"